To see what went into an automated decision and how it came out, a user needs to locate the decision and read both its inputs and its outcome; comparing versions is a further step. All three actions are available from Claude for decisions held in a Taktile workspace. The tool that provides them is the Taktile connector, listed in the Claude marketplace on claude.com, whose stated purpose includes explaining automated decisions.